Your Foundry organization is what gets linked to Anthropic when your own customers use Claude through your product on Claude in Microsoft Foundry. Your Anthropic account team makes that link. In this case you don't link the Azure subscription yourself, even though an Azure subscription can otherwise be a linked cloud account (a cloud account that you've proved you administer). "If you use Microsoft Foundry", in "Use user profiles on a cloud platform", says what to send the account team.